**Code review: a Debian sandbox Dockerfile for self-hosted Claude Managed Agents on Kubernetes**

A teammate wrote an image in which workers will run session tools for a self-hosted Claude Managed Agents server. The base is Debian, the target is Kubernetes, and the installed packages are Git, `curl`, and `jq`. The shell portion reads:

```dockerfile
USER worker
ENV histchars=
ENV INPUTRC=/etc/inputrc TERMINFO=/etc/terminfo HISTFILE=/dev/null
```

**Comment 1: packages.** Ripgrep is missing, and the worker's `grep` tool depends on it for searches. Please also verify that Git is 2.38 or later. Because this image targets Kubernetes, it needs an `nc` with support for `-z`, `-w`, and IPv6, which the sandbox's startup checks rely on.

**Comment 2: order.** The shell settings belong before any `USER` line, so move them up.

**Comment 3: completion.** Nothing appends `set disable-completion on` to `/etc/inputrc`. With completion active, the shell consumes each tab character in the agent's commands.

**Comment 4: terminal description.** `TERMINFO` must point to the directory with `d/dumb`, which the worker's `bash` reads. `/etc/terminfo` is the value for Alpine with `bash` installed. On Debian or Ubuntu, look in `/lib/terminfo` and `/usr/share/terminfo` and pick the one holding the file. Add a `RUN test` line with the same directory, so a missing file halts the build.

Assuming the file turns up in `/lib/terminfo`, the corrected lines are:

```dockerfile
ENV histchars=
RUN printf '\nset disable-completion on\n' >> /etc/inputrc
ENV INPUTRC=/etc/inputrc TERMINFO=/lib/terminfo HISTFILE=/dev/null
RUN test -r /lib/terminfo/d/dumb
USER worker
```

An Alpine image would use `/etc/terminfo` in the third and fourth lines.